`client.organization.workspaces.rate_limits.list()` is the Anthropic Python SDK method for the workspace list endpoint of the Rate Limits API, which needs Admin API credentials. Given a workspace ID and `include_inherited=True`, it returns overrides and inherited organization values. Looping over the result fetches further pages automatically. Entries have `group.type`, `models` and `limits`, and each limit has `type`, `value` and `source.type`.

```python
client = anthropic.Anthropic()

rate_limits = client.organization.workspaces.rate_limits.list(
    "wrkspc_01JwQvzr7rXLA5AGx3HKfFUJ",
    include_inherited=True,
)

for entry in rate_limits:
    models = f" ({', '.join(entry.models)})" if entry.models else ""
    print(f"{entry.group.type}{models}")
    for limit in entry.limits:
        print(f"  {limit.type}: {limit.value} ({limit.source.type})")
```